**`statusline-setup` and `web-fetch` in Claude Code**

`statusline-setup` and `web-fetch` are two built-in helper agents in Claude Code. `statusline-setup` runs on Sonnet, and Claude uses it when you run `/statusline` to configure your status line. `web-fetch` is used when Claude reads a web page in a session that uses this subagent. It runs on Haiku, or on the model of the conversation that starts it when it can't use Haiku.